`ending_date` sets the exclusive end of a date range on the Claude API's beta Get Connector Usage endpoint (Claude Enterprise plan, `read:analytics` scope). It is a UTC YYYY-MM-DD date and is valid only alongside `starting_date`. It can be at most today and at most 366 days after `starting_date`. If omitted, it defaults to today; that default is resolved once, when the first page is served, and reused for the rest of the pagination sequence.

```
GET /v1/organizations/analytics/connectors?starting_date=2026-02-01&ending_date=2026-03-01
```